**Q: We've got a Zoom Video SDK app on iOS, and I told a teammate we should hold off on starting our own media until the SDK confirms we've joined. Was I right?**

You were. The iOS Video SDK lifecycle guide in the partner-built Zoom plugin, which is in Anthropic's knowledge-work-plugins repository, gives the instruction as "Start local media after join success callback." Local media means the media on the app's own side, as opposed to that of remote participants. The trigger is the callback reporting a successful join, so making the join request is not enough. In the guide's flow, the start/stop local media stage sits directly after the join session stage.